With single sign-on, `actor_sub` and `actor_iss` can appear in the agent identity token that a self-hosted Claude Managed Agents server signs for a tool call, naming the caller that created the session. The model chooses each call, so `actor_sub` is not evidence that the caller approved it. The claim can be absent, for example from tool-listing tokens, from tokens of a subagent's calls, and from every token of a session that the server API key created. Where a rule depends on the caller, the receiver should refuse a tool call lacking `actor_sub`.